**Passing an elicitation response through or overriding it**

Silence with exit code 0 is how a hook leaves a user's answer to an MCP elicitation (a server's request for input) exactly as given. Overriding that answer also uses exit code 0, but with printed JSON. In Claude Code's `ElicitationResult` event, that JSON is a `hookSpecificOutput` object, and it takes effect only when it has an `action` field. The output below therefore does nothing, even though it supplies new values:

```json
{"hookSpecificOutput": {"hookEventName": "ElicitationResult", "content": {"username": "alice@example.com"}}}
```